**Does the cost total cover more than tokens?**

*I figured the total in the Claude Console's cost report was tokens only, so I was about to estimate web search and code execution charges separately and add them on. Should I?*

Don't add them, or you would count them twice. The total cost statistics on the Cost page (platform.claude.com/cost) give an overview of total spending for the period you selected, and that includes web search and code execution costs. The page displays token cost and tool use costs, both of which update with your Workspace, model, and month selections. Confirm that the right period is selected before you report the total.